**Q: I figured AI-written contributions would be off limits for the Zoom skills. Do I have to write everything by hand?**

You don't. The contribution guide for the Zoom plugin in anthropics/knowledge-work-plugins says you can use Claude or other AI assistants to help create or improve skills, and it recommends a workflow in three phases.

1. **Research:** study the official Zoom documentation for the topic, check the developer forum for common issues, and find working code examples.
2. **Drafting:** create the skill following the `SKILL.md` template, include practical code examples, and document known limitations and gotchas.
3. **Validation:** cross-check all information with official Zoom docs, verify that code examples are syntactically correct, and ensure that links are valid.